**`Dependency "<dep>" is not installed`**

This Claude Code plugin error means a dependency that the plugin declares isn't installed. You can either uninstall the plugin or install the dependency from your shell:

```shell
claude plugin install <dep>@<marketplace>
```

A marketplace is a catalog Claude Code installs plugins from. If the dependency's marketplace isn't registered yet, add it and then run `/reload-plugins` in your session, which installs the dependency if it can be resolved.